**Q: I'm mapping our department's process onto the litigation-legal demand intake. What do the final core questions cover on timing, history and sending?**

The last three core questions in the demand-intake skill of Anthropic's claude-for-legal repository are deadlines, prior outreach and distribution. Deadlines covers the external deadline driving the demand (statute of limitations, ongoing harm window or business event) and the recipient's compliance deadline, which uses the response window captured in the "Posture for this matter" step. Prior outreach asks whether the issue was raised informally, whether there was any response and why escalation is happening now. Distribution covers the delivery method, which has no practice-level default, the signer, and copies to internal stakeholders, counsel and the insurance carrier if tendering pre-demand under the practice-level tender-timing rule.